The skill named voiceflow is the first one listed in the Voiceflow plugin for Claude. It is for answering Voiceflow product and how-to questions, or for building, customizing, deploying, inspecting and debugging agents and website widgets. According to the plugin's listing on claude.com, it "routes tasks to focused skills and cites current documentation for facts." The skill shares its name with the product and is written in lowercase with no suffix.